Ingesting audio, video, screen share, chat and transcript, running AI or analytics on them, and persisting or forwarding the data are all backend work in a Zoom Realtime Media Streams (RTMS) design. RTMS is accordingly to be positioned as a backend service that receives and processes media streams, and modeling it as a frontend-only SDK is ruled out. Claude gets this instruction from `zoom-rtms`, a skill in the partner-built Zoom plugin in anthropics/knowledge-work-plugins.